A student on a tight budget applies a patch, runs the sample without paying for a model, and sees device questions still taking the old path. She suspects the patch failed. In the support-desk example of anthropics/single-agent-loop-kit, this is the documented behavior of the offline stand-in.

The patch is `as-tool-diagnostics.diff`, which makes the `diagnostics` subagent a tool. The stand-in's router rules only know `delegate`, so with the diff applied an offline run still sends the device tasks down the old route and never reaches the new tool. Offline, the new path was covered by the five unit tests in the diff. It first met a model in the paid run of 2026-10-09, made with `KIT_MODEL=claude-opus-5`. An offline run therefore tells her nothing about the tool path.